A translation bureau wants to find past jobs that resemble a new one. Its developer maintains a spreadsheet of synonyms and is considering training a small network in-house once the list becomes unmanageable.

Embedding models already do this work: they turn text into numerical vectors that measure semantic similarity. Much like generative models, they depend on powerful neural networks to capture semantic context and compress it. Anthropic does not offer one, and Voyage AI by MongoDB is one provider, though assessing several vendors is advisable. Voyage AI's researchers optimize every component of the embedding process, among them model architecture, data collection, loss functions and optimizer selection.

For the best general-purpose and multilingual retrieval quality, the bureau can call `voyage-4-large` through the `voyageai` Python package:

```python
import voyageai

vo = voyageai.Client()
past_jobs = ["User guide for an espresso machine"]
embds = vo.embed(past_jobs, model="voyage-4-large", input_type="document").embeddings
```